**Effective spend limits for just a few people, without pulling the whole org?**

Filter with `user_ids[]`. The Claude API's List Effective Spend Limits endpoint (Claude Enterprise organizations only, not Claude Console) accepts this optional array and restricts the report to the members you list. Members are identified by tagged user ID, the identifier that starts with `user_`.

```bash
curl -G https://api.anthropic.com/v1/organizations/spend_limits/effective \
    --data-urlencode 'user_ids[]=user_01WxYzAbCdEfGhJkMnPqRsTu' \
    -H 'anthropic-version: 2026-10-21' \
    -H "Authorization: Bearer $ANTHROPIC_API_KEY"
```

The array holds at most 100 entries. To check a longer list of members, break it into batches of 100 or fewer IDs and send one request per batch.